Claude's text watermark, which Anthropic places in text generated by supported models, has sampling guidance that names six models. The Opus entries are Claude Opus 4.6, Claude Opus 4.5, and Claude Opus 3, the last with model access on request. The Sonnet entries are Claude Sonnet 4.6 and Claude Sonnet 4.5, and Claude Haiku 4.5 completes the list. For any of these, a Claude API request whose output has to be watermarked leaves out the sampling parameters `temperature`, `top_p`, and `top_k`.